**Invariants I6 and I7 in validate-plugins**

I6 and I7 are the two invariants of the `validate-plugins` action in anthropics/claude-plugins-community that apply only to per-file repos, meaning Claude plugin marketplace repositories that store one entry per file. I6 requires `plugins/<x>.json` to have `.name == "x"`. I7 requires that a pull request not edit the assembled `marketplace.json` directly. Setting the `entries-dir` input enables both:

```yaml
        with:
          marketplace-path: .claude-plugin/marketplace.json
          entries-dir: .claude-plugin/plugins
```